Naming your tools during Claude plugin customization maps each skill to the right connector, the link between Claude and an outside system. Skills in Anthropic's pre-built plugins refer to tools only generically, as "the CRM" or "the data warehouse." Once you name yours, `/variance-analysis` can query Snowflake and `/call-prep` can read from Salesforce without asking, for example. If you name a connector that isn't enabled yet, Claude lists it for you to connect later.